**Q: Is there a PATCH-style call to append a single plugin to a Claude Tag Bundle? I'd rather not touch the other entries.**

No. A Claude Tag Bundle is what gives Claude tools in the Slack channels and workspaces it's attached to, and its plugin list is written as a whole. Every update carries a complete list, and that list replaces whatever the Bundle held before.

To add a plugin, read the current list, append the new `plugin_` ID, and send everything back. To remove one, read the list and send it back with that ID left out. Do the read immediately before the update, since any plugin missing from your request is removed. The Claude Tag API is in beta and is open only to Claude Enterprise organizations.